**New to this: does Python or anything else have to be installed on our agency devices for Claude Desktop to run commands under Claude for Government?**

It depends on which part of Claude Desktop people use. Code runs its commands with the software installed on the device, so any device used for Code needs the software that your users' work requires. If that work depends on Python, for instance, the device has to have Python.

Cowork and Advanced file analysis in Chat work differently. They run their commands in the app's own virtual machine, and that virtual machine includes Python. When you plan device software for a Claude for Government deployment, find out who will use Code and what their work needs.